**Decision guide: Bug, How-to or Feature request?**

The ticket-triage skill in the customer-support plugin (anthropics/knowledge-work-plugins) tells Claude to give every ticket a primary category, with a secondary category as an option. The choices are Bug, How-to, Feature request, Billing, Account, Integration, Security, Data and Performance. All nine come with a description and signal words, which are terms in a ticket that suggest the category. This guide covers the first three.

**Is the product behaving incorrectly or unexpectedly?** Choose Bug. Words such as error, broken, crash and not working point here, and so does the statement "It used to work and now it doesn't."

**Does the customer need guidance on using the product?** Choose How-to. Look for "how do I", "where is" or configure. The skill's typical phrasing for this case is "How do I make it work?"

**Does the customer want a capability that doesn't exist?** Choose Feature request. Signals include "would be great if", "wish I could" and "any plans to". The skill also places "I want it to work differently" in this category.

**Do two readings apply?** The skill's tips settle several ties. When a customer reports both a bug and a feature request, the bug is primary. When a bug prevents login, the category is Bug and not Account, because root cause drives the category. In doubtful cases the advice is to lean toward Bug.

Category is one of three decisions in this step of the workflow. Claude is also told to set a priority from P1 to P4 based on impact and urgency, and to identify the product area that the issue maps to.